Python's `secrets` module produces the random values for each click on a Claude sign-in button, and `authlib` derives the PKCE challenge:

```python
state = secrets.token_urlsafe(32)
nonce = secrets.token_urlsafe(32)
code_verifier = secrets.token_urlsafe(64)
code_challenge = create_s256_code_challenge(code_verifier)
```

The URL is then `f"{AUTH}/oauth/authorize?{query}"`, with `AUTH = "https://auth.claude.com"` and `query` built by `urlencode` from the authorization parameters. The handler saves the values in the user's session and answers with a 302. In the Sign in with Claude example (Claude Platform, beta), the function wrapping this logic is named `authorization_request()`.